Break Down the Topic is the first step of the `/research` slash command in the research-agent demo from Anthropic's claude-agent-sdk-demos repository. It tells Claude to identify 2-4 key subtopics or angles to investigate, and to ensure comprehensive coverage without redundancy. The subtopics chosen here matter for the next step, Parallel Research, in which researcher subagents are spawned for each one.